Daniel administers Claude for a publishing house on the Enterprise plan. He turned on **Restrict to roles with Claude Tag access** and put the interns in a group whose custom role has **Claude Tag in Slack** off. Most staff still get answers from Claude in Slack, and so does one intern.

Two rules of Claude Tag, the Claude app in Slack, explain both results. First, every built-in role, including User, Owner, and Primary owner, grants **Claude Tag in Slack** automatically. The restriction blocks only members on a custom role that doesn't grant it, so staff on built-in roles keep access. Second, any grant wins: a member who belongs to more than one group keeps access if any of their roles grants the capability.

Daniel should check the intern's other memberships at `claude.ai/admin-settings/groups` and the roles those groups hold at `claude.ai/admin-settings/roles`.